`claude_code.token.usage` is the token counter that Claude Code exports through OpenTelemetry. It is incremented for the same requests as the cost counter, `claude_code.cost.usage`. Alongside the standard attributes that every Claude Code metric includes, it carries `type`, `model`, `query_source`, `speed` and `effort`. The `speed` attribute reads `"fast"` when the request used fast mode and is absent otherwise. Six attribution attributes complete the set: `agent.name`, `skill.name`, `plugin.name`, `marketplace.name`, `mcp_server.name` and `mcp_tool.name`. These have the same definitions and redaction behavior as on the cost counter, so some names can appear as a `"custom"` or `"third-party"` placeholder.